**Traditional and Agentic Development Compared**

Anthropic's article "What are the key benefits of transitioning to agentic coding for software development?" contrasts conventional practice with agentic coding, in which AI agents such as Claude Code execute development tasks autonomously. The table sets out four of its contrasts, all of them Anthropic's claims.

| Area | Traditional approach | Agentic approach |
|---|---|---|
| Role of AI | Tools complete syntax and answer documentation questions. | Systems navigate codebases, understand dependencies, modify multiple files and verify that their changes work. |
| Investigating a change | Developers spend hours tracing function calls, data flow and dependencies. | Agents complete the investigation in minutes. |
| Onboarding | New developers need weeks or months. | Onboarding drops from weeks to one or two days. |
| Scaling | Headcount grows in proportion to system complexity. | Ten engineers with agentic systems tackle workloads that traditionally require twenty or thirty. |

The investigation row reflects what Anthropic calls cognitive overhead. One simple feature might touch dozens of files, spanning the API endpoint, data models, validation logic, database queries, frontend components and tests. Agents follow a user action from frontend through API layers to database queries, find where data structure changes must propagate and know which tests need updating.

Onboarding shortens because newcomers can have an agent explain system architecture, trace feature implementations or clarify design patterns without interrupting senior colleagues. The article says this ends the bottleneck in which only a few senior engineers understand critical systems.

Anthropic ranks the last row highest, calling the break in the linear relationship between system complexity and team size the most strategic benefit. It presents this as multiplying developers' effectiveness rather than replacing them.